An auction-catalog writer on Claude Mythos 5.1 gets a `CHAIN-BREAK` line from `prefix_diff.py`, the script that compares consecutive captured Claude API requests, and its maintainer wants a short list of suspects before opening the code.

The line belongs to preserved thinking, under which `thinking` blocks replayed from earlier turns are validated by the API. It fires when already-sent turns come back with those blocks changed in a way the API rejects. Two such changes are a block removed from the middle of the sequence and blocks put in a different order. It also fires when summarized messages have not been removed.

That gives three places to look: a filter that drops selected thinking blocks, a sort or merge that rearranges them, and a summarizing path that leaves the summarized messages in the request. The line counts in the script's exit status and marks a real break.